Minutes after installing Claude Code, a data analyst named Hana tries to attach her dashboard service to her claude.ai account from the terminal. The command quits with `--web isn't available yet`.

That message comes from `claude mcp add --web`, which adds a remote MCP (Model Context Protocol) server to claude.ai as a connector. Hana should first confirm that her setup supports it: v2.1.330 or later on Pro, Max, or Ultra, or v2.1.332 or later on Team or Enterprise. Then she should try again, because the check for her plan may not have finished.

If the message stays, she can put the server in her Claude Code configuration with `claude mcp add --transport http`. On a Team or Enterprise plan there is another route. She can connect the connector at claude.ai/customize/connectors if it is listed there, or ask an Owner to add it in **Organization settings > Connectors**.